Who takes part in a Slack group DM can keep Claude Tag from answering in it. One case arises in an Enterprise Grid, when the participants have no workspace in common. The other can't be altered by any admin setting, and it occurs when a person from a different company is in the conversation by way of Slack Connect.